**When a Claude Tag action is recorded under a member's name**

An audit of channel work may find an action from a Claude Tag task logged under a person's name. By default this isn't what happens, since Claude acts as itself in channels and those actions are attributed to its service-account identity. A member's name appears when the task ran with that member's permissions, which is the case for tasks that use the member's personal connectors.